At a regional accounting firm, the office manager asked a helpdesk technician named Tom to connect Claude to the firm's Ping login. Tom is a regular member of the firm's Claude Team plan and has limited rights in Ping, and he is unsure whether he can do the job himself.

Setting up single sign-on between Claude and Ping Identity needs administrative rights on both sides. In Claude, the person must hold the Owner or Primary Owner role on a Team or Enterprise plan. In a Console organization, the required role is Admin. In Ping, the person needs PingOne Environment Admin access when using PingOne, or PingFederate Admin access when using PingFederate. Since Tom holds neither a qualifying Claude role nor Ping admin access, the firm's Claude Owner and its Ping administrator have to carry out the configuration.